A researcher wants a bot on a lab server with no screen or camera to join online seminars and take part in the audio only.

The Zoom plugin's session-join example for the Zoom Video SDK on Linux is set up for such a headless bot. In its `ZoomVideoSDKSessionContext` it keeps local video off, connects audio and leaves the bot unmuted:

```cpp
session_context.videoOption.localVideoOn = false;  // Headless bot
session_context.audioOption.connect = true;
session_context.audioOption.mute = false;

// For headless Linux: Virtual audio speaker
// Uncomment if you have implemented VirtualSpeaker class
// session_context.virtualAudioSpeaker = new VirtualSpeaker();
```

The last line is the example's suggestion for headless Linux, and its troubleshooting notes give it as the fix when there is no audio. It ships commented out, so the researcher should enable it only after implementing a `VirtualSpeaker` class.